**A `cd` inside a backgrounded Bash command (TypeScript Agent SDK)**

If a command run by the `Bash` tool goes to the background and includes `cd`, `pushd`, `popd`, `chdir` or a similar directory-change builtin, the session's working directory stays where it was. From Claude Code v2.1.210 onward, the tool result says so in a dedicated string. TypeScript Agent SDK code reads that note from the `backgroundCwdHint` field of `BashOutput`, which is optional.

```typescript
import type { BashOutput } from "@anthropic-ai/claude-agent-sdk/sdk-tools";

function showCwdNote(out: BashOutput) {
  if (out.backgroundCwdHint) console.log(out.backgroundCwdHint);
}
```